Before launch, the two engineers behind a podcast-transcript cleanup agent must settle who will lock down the machine where the agent runs its commands. In Claude Managed Agents (beta), that duty follows from where the agent's tools run. With a cloud environment, Anthropic secures the sandbox. With a self-hosted sandbox, the team secures it and is responsible for both isolation and hardening.

The recommended choice is cloud, unless the tools must run on infrastructure that you control. This team has no such constraint, so a cloud environment takes sandbox hardening off their task list.

Two things are the same under either option: the compliance coverage of Managed Agents and how long it keeps session history. Sessions are stateful resources, and their transcripts persist until you delete them.